**If the Core Maintainers vote yes on a last-month fix to the MCP spec, can it be merged right away?**

The vote alone isn't enough. SEP-3398, the Model Context Protocol (MCP) process proposal accepted on 2026-10-14, requires both approval and validation to be complete before merging a correction during hard freeze, which begins 1 month before release. Affected implementation maintainers review the change, and the relevant regression and conformance checks are run. Where observable protocol behavior changes, the applicable conformance coverage is updated. The process also records the vote, the decision, the validation results, and any changed implementation guidance. Affected SDK maintainers are notified, and the SDK readiness summary and release notes are updated.